The catch-up skill, part of the Glean plugin for Claude, brings a user up to date on what they missed while away. It works over a defined time window and covers meetings, decisions, action items, mentions and important threads. Trigger phrases, the wording that calls up the skill, include "what did I miss" and "catch me up".